# Comparison: one issuer, three audiences in Claude Tag's federated agent access

Claude Tag's federated agent access gives Claude an identity token whose issuer says who signed it and whose audience (`aud`) says who should accept it. The issuer is `https://identity.anthropic.com/agents` for every connection type. The audience depends on what you connected.

| Connection | Where the issuer is configured | Audience |
| :- | :- | :- |
| AWS role | URL of the IAM OIDC identity provider | The provider's audience list includes `sts.amazonaws.com` |
| Google Cloud identity | Issuer of the workload identity provider | The provider's full resource name |
| Authorization server | The server's token verification | The server's issuer identifier, or the token endpoint URL |

**AWS.** The URL must be exact and keep the `/agents` path, though AWS displays it with `https://` removed. Check the URL and audience list when CloudTrail shows `InvalidIdentityToken`.

**Google Cloud.** Enter the full resource name in the console's **Workload identity provider** field. The provider also needs an attribute mapping from `assertion.sub` to `google.subject`, and from `assertion.tenant` to `attribute.org` if your condition or grants rely on it.

**Authorization server.** The `aud` claim arrives as a one-element array. Its value is the issuer identifier exactly as you typed it when connecting the server; the token endpoint URL, exactly as registered, applies only if you left the identifier blank. Read it from the **Audience** row of the **Connect an authorization server** dialog. The server fetches keys through the discovery document of Anthropic's issuer, allows ES256 alone, and accepts both `oauth-wag+jwt` and `JWT` in the `typ` header. Some libraries need configuration before they allow `oauth-wag+jwt`.